A Claude Code user who wants to learn Turf, the OpenTofu-based infrastructure-as-code plugin in the Claude marketplace, can do so with a command its listing describes as "A hands-on walkthrough of Turf on real examples, one use case at a time." Nothing starts the walkthrough except the user typing the command, which is `/turf:guide`.